**Q: Default for Claude finding login codes in email: on or off? Team vs. Enterprise?**

It differs by plan. The setting is named **One-time sign-in codes**, and it lets Claude find sign-in codes in users' connected apps, such as email, and offer them for approval.

* **Team plans:** on by default.
* **Enterprise plans:** off by default. On January 19, 2027, it turns on by default where the feature is available, unless an owner has chosen to keep it off.

"Where it's available" matters, because some organizations don't get the feature, including those that have enabled HIPAA, zero data retention, or customer-managed encryption keys.